**Q: I assumed an eval gives the same number every time if nothing changes. So one baseline run of `/eval-builder` before I edit my review rules is fine, right?**

Scores can differ between identical runs, so run the eval twice before you touch `REVIEW.md`. The gap between those two results shows how much the scores move with no change at all. The scores in question are recall (how many known bugs `/code-review` caught) and noise (average comments per review of a healthy pull request).

Each run counts toward your usage. Claude shows the number of reviews and the run's cost limit beforehand, and your total can exceed that limit. `/eval-builder` is a Claude Code public beta that needs a Claude subscription and v2.1.346 or later.